Roughly triple the bill is what coding runs at default effort would have cost with every input token charged at the input price. Anthropic's multiples, worked out from recorded token counts on its 478-problem SWE-bench Pro subset, are 3.1 for Claude Sonnet 5.5 at `high` (cache reads at $0.10 USD per million tokens) and 3.3 for Claude Opus 5.5 at `medium`. Those effort levels are each model's default. The Claude Platform feature that avoids the extra spend, by billing repeated context as cache reads, is prompt caching.